How much an agent thinks in Claude Managed Agents depends on the model behind it. With a Claude 4.5 model, thinking is measured against a token budget that the platform fixes and the developer has no way to adjust. This mode is extended thinking. Switch the agent to a model that isn't a Claude 4.5 model, and Claude itself settles whether thinking is needed and how far to take it. That second mode, the one Managed Agents uses everywhere else, is adaptive thinking.